**I killed a test job halfway and have a few unsent lines of output. How do I lay out the `failed` result's `content`?**

For an async tool call on the Claude API, meaning a call whose latest result still says `running`, build the text in three parts and keep this order. Open with whatever identifies the work, such as the job ID. Follow it with output that you haven't sent to Claude yet. Close with `This tool call was stopped before it finished. Its outcome is unknown.`

For job 12, the `content` could read:

```text
Job 12: 150 of 228 tests done. FAILED test_logout
This tool call was stopped before it finished. Its outcome is unknown.
```

The result only informs Claude that the call ended, so killing the job in your own code was still necessary.